Including `code_execution` in a Claude API request's `tools` array makes the sandbox available without forcing its use. A supported model such as `claude-opus-5-6` replies directly, with no code run, to simple arithmetic, well-known math facts, simple unit conversions and translations. The same applies to factual, conversational and creative requests. For a borderline request where code is wanted, ask for it explicitly, with wording like "run code to verify this."